Manual mode is the Claude Code permission mode that starts with read-only permissions. Whenever Claude Code needs to edit files, run tests or execute commands, it asks the user first. The user then chooses between approving the action once and allowing it from then on. A built-in set of read-only commands, including `ls`, `cat` and `git status`, runs without asking.